**Q: If my Claude Managed Agents coordinator spawns copies of itself, won't those copies spawn their own copies and recurse forever?**

They can't. In a Managed Agents (beta) multiagent session, the roster is the list of agents that the coordinator may delegate to, and the entry `{"type": "self"}` lets it hand self-contained sub-tasks to copies of itself. A copy runs with the coordinator's model, system prompt and tools, with one thing removed: the ability to delegate further. Delegation therefore stops at the copy.

Each copy works in its own thread, a context-isolated event stream with its own conversation history, and sends back a report. The coordinator then combines what the copies report.